**400 mentioning `event_deltas` when opening a Managed Agents stream. I passed `content_block_delta`, like Messages API streaming.**

That parameter takes the types of events you want previewed, and Claude Managed Agents (beta) accepts just two: `agent.message` and `agent.thinking`. Any other value returns a 400 naming `event_deltas`, and so does a request with more than 100 values. A valid opt-in in Python looks like this:

```python
stream = client.beta.sessions.events.stream(
    session_id=session.id,
    event_deltas=["agent.message", "agent.thinking"],
)
```

Over raw HTTP, repeat `event_deltas[]` once per event type. Expect a different wire format from the Messages API: the delta type here is `content_delta`. With `agent.thinking` you get only an `event_start` as a sign that thinking has begun, and no deltas follow it.